**Q: Can I dump a bunch of tasks on a Claude Code project at the end of the day and leave, or will it sit there waiting for my OK?**

You can leave. Send the batch of tasks to the project conversation, tell Claude to start without asking you to confirm, and walk away. An individual thread (the session handling one task) may still need an answer from you, and you'll find those under **Waiting on you** when you return.

If part of the work should run on a schedule, ask Claude to set it up as a cloud scheduled task. Both options belong to Claude Code Projects, which is in public beta on Pro, Max, Ultra, Team, and Enterprise plans.